**Writing a lint check for Claude Managed Agents domain lists (Python)**

Two built-in Claude tools accept web domain restrictions, `web_search` and `web_fetch`, and two fields express them. `allowed_domains` lists the only hosts a tool can reach, while `blocked_domains` lists hosts it can never reach. In Managed Agents, which is in Beta for this feature, one of these lists goes on the tool's entry in the agent toolset, and calls carry the `managed-agents-2026-04-01` beta header.

Three Managed Agents rules are simple to test before deployment. The function below is plain Python and calls no SDK.

```python
def lint_domains(tool, domains):
    problems = []
    if len(domains) > 64:
        problems.append(f"{tool}: {len(domains)} domains, limit is 64")
    for domain in domains:
        if not domain.isascii():
            problems.append(f"{tool}: {domain} is not ASCII")
        if tool == "web_fetch" and "/" in domain:
            problems.append(f"{tool}: {domain} includes a path")
    return problems
```

**The length test** runs on one list at a time, because the ceiling of 64 domains applies to each list separately. Exactly 64 entries pass, and 65 do not.

**The character test** covers both tools and both fields. Any domain in a toolset list has to be ASCII.

**The path test** is guarded by the tool name, since the rule against paths is stated for `web_fetch` domains. The call `lint_domains("web_fetch", ["example.com/guides"])` reports a problem, and `example.com` alone passes.

All three rules mark differences between Managed Agents and the Messages API, so the function should be pointed only at toolset configuration. The Messages API, for instance, accepts Unicode entries, though it recommends against them. The function covers these three rules only and does not confirm that the beta header is sent.